Hard expiry applies to the refresh tokens that `ant auth login`, the Anthropic CLI's interactive sign-in, leaves in a profile. The expiry does not slide forward with use, so a busy profile eventually runs out too. When a profile that used to work begins failing Claude API authentication, sign in again before debugging anything else. Ruby gem users should check the gem's Claude API guidance first.

```sh
ant auth login --profile <name>
```